A developer running the Claude Cookbook's scheduled repository reviewer notebook wants a warning when a follow-up review finishes normally but can't be tied to the earlier one. Watching for crashes misses that case. The notebook, written with the Python Claude Agent SDK, prints a `RESUME-LINK-BROKEN` line when the two session ids differ, when the first review's id was not echoed, or when run 1 had findings and none were recalled:

```python
if second.session_id != first.session_id or not echoed or (prior_ids and not matched):
    print(
        f"RESUME-LINK-BROKEN same_session={second.session_id == first.session_id} "
        f"recalled_findings={len(matched)}/{len(set(prior_ids))}"
    )
```

`first` and `second` are the two runs, `echoed` says whether the earlier review id came back, `prior_ids` holds run 1's finding ids, and `matched` holds those recalled. The marker prints on a completed run by design, so `REVIEW-CYCLE-COMPLETE` still follows. A completion line alone doesn't show that the link held.